A veteran warehouse buyer knows which orders to approve and which to hold, and those rules live in her head. Her manager sees that connecting Claude to the ordering system gives it buttons to press but none of her judgment.

For such cases Anthropic's "The Complete Guide to Building Skills for Claude" offers Pattern 5, domain-specific intelligence, used when a skill (instructions for Claude in a SKILL.md file) adds specialized knowledge beyond tool access.

The guide names four key techniques: domain expertise embedded in logic, compliance before action, comprehensive documentation, and clear governance. Its own example is financial compliance, where checks run first, an IF/ELSE branch decides whether to process or flag for review, and decisions are logged. The manager can write the buyer's rules in that shape: check, then act or flag, then record.